`match.subject_prefix` and `match.audience` are the federation rule fields that select a SPIFFE workload for Claude API Workload Identity Federation. The first is checked against the `sub` claim of the JWT-SVID, the workload's signed token, which carries its SPIFFE ID. The second is checked against `aud` and should be the audience the workload requests, such as `https://api.anthropic.com`. SPIFFE IDs are URI strings that `subject_prefix` handles as opaque text, so an exact value works and so does a prefix ending in `*`. More complex patterns call for a Common Expression Language (CEL) `condition`.